**Q: Would `sales.report.v2` be accepted as the name of an Agent Skill? What about `SalesReport2`?**

Neither meets the rules. The `name` field in an Agent Skill's `SKILL.md` YAML frontmatter may contain only lowercase letters, numbers and hyphens. The first candidate has periods, and the second has capital letters. Spaces and underscores fall outside the allowed set as well. Digits are fine, so a hyphenated lowercase version satisfies the character rule:

```yaml
name: sales-report-v2
```

Using legal characters isn't the whole check. The name also cannot use reserved words, cannot contain XML tags, and has a maximum length of 64 characters.